One connected app, or a set of websites the user has approved: that is what any single widget built by Claude for an iPhone, iPad, or Android Home Screen can draw on. Because certain widgets require access to apps or other information, users should usually expect a permission request from Claude beforehand. Anthropic described these rules for Claude Home Screen widgets in its December 14, 2026 beta announcement.